# Troubleshooting: 403 responses and session length in Claude Tag cloud connections

These entries cover Claude Tag's federated agent access, through which Claude in a Slack channel reaches AWS or Google Cloud by exchanging an identity token for cloud credentials.

**AWS keeps answering 403.** Claude doesn't necessarily sign in for each request. It can reuse a role session's credentials for the same agent until shortly before they expire. When AWS keeps answering with 403, Claude signs in again within about five minutes. That timing is current behavior and may change.

**One agent shows more than one AWS role session.** This is expected, because an agent can have several role sessions at the same time.

**AWS sessions still end after an hour, although the role allows longer.** The role session is 1 hour long. Claude Tag's exchange doesn't request a longer one, which makes a higher maximum session duration on the role ineffective.

**A Google API answers 403 although IAM grants the permission.** Check whether that API requires an OAuth scope of its own. A federated Google Cloud identity always carries this scope:

```
https://www.googleapis.com/auth/cloud-platform
```

No setting changes it. For Google Cloud APIs, IAM decides what the credential can do. An API that needs its own scope is different: it answers 403 whatever IAM allows, so granting more IAM roles won't fix that response.